Anthropic's legal summarization cost estimate covers 1,000 sublease agreements of 300,000 characters each, at 108,000 input tokens per agreement.

| Cost for 1,000 agreements | Claude Opus 5.5 | Claude Haiku 5.5 |
| --- | --- | --- |
| Input | $432.00 USD | $54.00 USD |
| Output | $124.00 USD | $7.75 USD |
| Total | $556.00 USD | $61.75 USD |

The Claude Haiku 5.5 column uses that model's long-prompt prices, which apply to prompts over 100,000 tokens, because every agreement exceeds that length.